# How to Build an Eval Dataset and Turn It Into Prompts for Claude (Python)

This guide covers the part of a prompt evaluation workflow that produces Claude's responses for later grading.

**1. Write the prompt as a template.** In Python, an f-string with a placeholder works well. The `{question}` slot is where each test input goes:

```python
prompt = f"""
Please answer the user's question:

{question}
"""
```

**2. Collect an eval dataset.** An eval dataset is a set of sample inputs that get interpolated into the template. Choose inputs that resemble the questions or requests the prompt will receive in production. A small starting set looks like this:

```python
dataset = [
    "What's 2+2?",
    "How do I make oatmeal?",
    "How far away is the Moon?",
]
```

Three records are enough to learn the process. Evaluations of real applications might use tens, hundreds or even thousands. You can write the records yourself or have Claude generate them.

**3. Merge each record with the template.** An f-string is filled in at the moment it is evaluated, so build it once per question:

```python
prompts = []
for question in dataset:
    prompt = f"""
Please answer the user's question:

{question}
"""
    prompts.append(prompt)
```

For the first record, the finished prompt is the instruction "Please answer the user's question:" followed by "What's 2+2?".

**4. Send every completed prompt to Claude.** Each prompt goes to Claude through the Claude API and yields one response. Keep each response paired with the question that produced it, since those pairs are what the grading step of the workflow examines next.